After months of weekend work on a new valve design, a mechanical engineer reads a screening memo in which most checks came back clear. He wants to know whether this means he can get a patent, and whether filing is now his call. The memo came from `/invention-intake`, the first-pass invention screen in the ip-legal plugin of Anthropic's claude-for-legal GitHub repository, and its closing notice for non-lawyers answers him: "This is a screening tool for your disclosure, not a patentability opinion. The decision about whether to file — and how — belongs to a registered patent attorney or agent." The skill is built this way because patentability is a conclusion that a registered practitioner reaches after a prior-art search and claim construction, and the skill does not run a prior-art search. Both whether to file and how to file stay with that practitioner.